**Q: I heard Claude Code's local reviews started picking up a team's own review instructions. When did that happen, and where do the instructions have to live?**

Anthropic's claude.com changelog announced the change on Nov 30, 2026. According to that entry, local code reviews in Claude Code now follow the review instructions that a team keeps in a file named REVIEW.md. Two conditions describe the location. The file is the root REVIEW.md, meaning the one at the top level of the repository, and it is the one on the repository's default branch. A team that has written its review instructions there will have local reviews in Claude Code follow them.